To let an IT or security team member who isn't an Owner review how Claude settings compare with Anthropic's recommendations, a Claude Enterprise organization can include Security posture access in that person's custom role through role-based access control (RBAC). This route is unavailable to some organizations, HIPAA-ready ones among them. Owners and the Primary Owner can already view the page that this access opens, which is the security center.